**Why `keep-coding-instructions: true` can have no effect**

An output style in Claude Code may declare `keep-coding-instructions: true`, meant to retain the built-in software engineering instructions, and still see no difference. The cause is that some models receive Claude Code's shorter system prompt, which has no such section to keep, while others receive the full prompt, where the field works. To make the field dependable whichever model is running, select the full system prompt by setting `CLAUDE_CODE_SIMPLE_SYSTEM_PROMPT` to `0`.